Two researchers at a biology lab keep a list of useful Claude conversations by title. One title no longer matches anything, and they ask their IT administrator whether the conversation was deleted or only renamed.

The administrator can answer from the Claude Compliance API activity feed at GET `/v1/compliance/activities`. An update to a chat's metadata, such as its name or model, is recorded as a `claude_chat_updated` activity, while a deletion is recorded as `claude_chat_deleted`.

The update activity carries `claude_chat_id`, the tagged ID of the conversation, such as "claude_chat_01HX...". It also has an optional, nullable `claude_project_id` for the project the chat belongs to, if any, such as "claude_proj_01HX...". That lets him narrow the results to the lab's project. An optional `acted_through` field names software known to have made the update on the actor's behalf.